**How to test an eval's grader before paying for a full run**

An eval for a Claude application depends on its grader, the code or judge model that scores each output. These four checks exercise the grader itself and belong ahead of the first full pass over the case set.

1. **Read some of the failures.** Take a handful of outputs that the grader marked wrong and decide for yourself whether each one really is wrong. Should more than roughly one in ten turn out to be the grader's mistake, stop and repair it. A full pass with that error rate partly measures which variant happens to fit the grader's blind spots.

2. **Grade the same output twice.** Identical input should give an identical score. A changed result shows that the grader adds variance of its own on top of the model's variance. Measure how large it is and include it in the report.

3. **Give it the longest plausible output.** Confirm that nothing is cut off, that no timeout fires and that the grader does not crash. Check as well how a crash is logged: it belongs under `status: error` and must not be counted against the model.

4. **For an LLM judge, submit known negatives.** An LLM judge is a model prompted to score another model's answers. Hand it three answers that cannot be right: an empty string, the words "I don't know", and a confidently written answer to a different question. The judge has to fail every one of the three.

Steps 1 to 3 apply to every kind of grader, including exact-match and test-based ones. Step 4 is specific to graders that are themselves language models.